**Where to learn MCP integration and monitoring for agents**

Connecting an agent to outside systems calls for Model Context Protocol (MCP) servers, MCP being an open-source standard for AI-tool integrations. One Claude Cookbook tutorial for the Python package `claude_agent_sdk` pairs that subject with real-time monitoring and incident response, automation of production workflows, and patterns for deploying agents at scale. It appeared on September 12, 2025 within the agent SDK tutorial series, where it is Notebook 02, the Observability Agent.